`events.send`, a Claude Managed Agents call, appears in two routes of the Deal Desk solution in Anthropic's anthropics/cwc-workshops repository. The route `app/api/steer/[id]/route.ts` uses it for `user.message` and `user.define_outcome` events. The route `app/api/confirm/[id]/route.ts` uses it for `user.tool_confirmation` events, which confirm gated tool calls. Together they back the UI features for chatting, defining outcomes inline and confirming tools.